Render workers, billing services and a project-metadata server all live in one cluster at a video-editing startup. The platform engineer wants the pod that links Claude to the metadata server to have its outbound traffic limited.

The Anthropic Helm chart for MCP tunnels on Claude Platform (research preview) has Kubernetes NetworkPolicy settings for this. Inbound traffic to the proxy pod is already denied by default, because `networkPolicy.ingress.enabled` is `true`. Restricting outbound traffic is an additional step:

```yaml
networkPolicy:
  egress:
    enabled: true
```

After enabling it, populate `networkPolicy.egress.mcpServers` with pod label selectors or CIDR ranges that cover the upstream MCP servers, here the metadata server. The tunnel's own connection has a separate setting: traffic from cloudflared to the tunnel edge is allowed through `networkPolicy.egress.cloudflaredEgressCIDRs`. Apply the edited `values.yaml` with `helm upgrade`, passing `--version`.